**Q: Our tracing backend chokes on big spans. Can I limit how much text the Claude API puts in each one?**

Set `traces.max_content_bytes` on your telemetry destination. It is the most bytes of content that one exported span can contain, and it accepts values from 1 up to the API's maximum. In a request to the beta endpoint `POST /v1/organizations/telemetry_destinations`, the setting looks like this:

```json
{"traces": {"max_content_bytes": 1024}}
```

A value of `null` sets no bound of your own, so only the API's maximum applies, and leaving the field out on create does the same. If you send a value above the maximum, the error states the maximum. Content means model prompts and responses and tool inputs and outputs, and the cap applies once `content_mode` is `content`.